An operations lead moves a working Zoom audio app from a desktop into a Docker container, and the sound disappears. The team debates whether to keep adjusting the container's system audio.

The Zoom plugin's PulseAudio guide for the Zoom Video SDK for Linux, found in anthropics/knowledge-work-plugins, lists "No audio in Docker" as a common issue. Its stated solution is to use virtual audio devices in the SDK instead of system audio. In practice that means supplying the SDK's virtual speaker and mic in the application code, which the same guide shows in C++:

```cpp
session_context.virtualAudioSpeaker = new VirtualSpeaker();
session_context.virtualAudioMic = new VirtualMic();
```

The guide also calls this SDK route the better approach for Docker and headless environments generally, compared with creating PulseAudio virtual devices.